The `anthropic_beta_memory` resource of the Anthropic Terraform provider requires three arguments: `content`, `memory_store_id` and `path`. Two more, `betas` and `precondition`, are optional. In the documented example, the store ID comes from an `anthropic_beta_memory_store` resource in the same configuration:

```terraform
resource "anthropic_beta_memory" "example_beta_memory" {
  memory_store_id = anthropic_beta_memory_store.example_beta_memory_store.id
  content         = "Re-run a failed job once before you investigate; a second failure is not a flake."
  path            = "/runbooks/flaky-jobs.md"
}
```